**An empty tier map means "not reported"**

Seeing `{}` where Cyber Verification Program tiers should be says nothing about whether those tiers are inactive. It marks a Claude API response that skips tiers, and the list of user profiles is one such response. Partial maps do not occur: once tiers are included, each one gets a key even if it does not apply to that profile. Retrieving a single profile normally produces the complete map. This all-or-nothing behavior belongs to `programs.cyber.tiers` on the beta `BetaUserProfile`, returned when no user-profiles beta header is sent.